# Questions About the Flags and Tags in a `/demand-received` Triage

The `/demand-received` skill, in the litigation-legal plugin of Anthropic's claude-for-legal repository, produces a triage of an inbound demand letter. Its bracketed markers show a reviewing lawyer what to check.

**Is the triage a legal opinion?**
No. The template is headed "READ FOR TRIAGE, NOT OPINION" and describes itself as an intake scan and options analysis. Every merit call is counsel's.

**Where does `[SME VERIFY]` appear?**
It sits on the triage rating (substantial / debatable / weak / frivolous) and on the A/B/C/D recommendation, for counsel to confirm. Each cited authority carries `[SME VERIFY: applicability / currency / jurisdiction]`. The settlement-communication framing, recorded as labeled, substantively, neither or ambiguous, is also flagged for verification against the forum's applicable rule, since protection depends on conduct and context rather than the label.

**What do the citation tags mean?**
They record origin. `[Westlaw]`, `[CourtListener]`, `[Trellis]`, `[Descrybe]` or an MCP tool name marks a citation from a legal research connector. `[user provided]` marks one supplied in the demand. `[web search — verify]` marks a web result, and `[model knowledge — verify]` marks something recalled from training data.

**Which citations deserve attention first?**
The skill says those tagged `verify` carry higher fabrication risk and should be checked first. It forbids stripping or collapsing any tag.

**What happens when research on an authority is thin?**
Claude is told to report the number of results and the tool, then let the lawyer choose: widen the query, switch research tools, search the web, or keep the `[SME VERIFY]` flag and stop. Web results should be checked against a primary source before anyone relies on them.